Claude for Word, the add-in that brings Claude into Microsoft Word, does not inherit custom data retention settings that an organization might have set. Its inputs and outputs are deleted on the backend within 30 days of receipt or generation, apart from the cases outlined in Anthropic's privacy article "How long do you store my organization's data?". A custom retention setting in the organization does not carry over to the add-in.